**Comparison: Two Ways to Handle Guests With RSVPify and Claude**

The Claude marketplace listing for RSVPify, an event operations platform, shows two example prompts that both tag guests. One works on a file of guests, and the other sets rules for each new registrant.

| | Managing the guest list | Automating manual actions |
|---|---|---|
| Who is affected | 972 guests in an attached CSV | Every new registrant |
| First action | Import into the Leadership Summit event | Tag by company, taken from the email domain |
| Who becomes VIP | Anyone from Acme's exec team | Anyone from the top 20 accounts |
| Other tags | None | C-Suite for titles containing CEO, CFO or Founder; dietary restrictions from the intake question |
| Seating | The VIP-tagged executives go to the head table | Not requested |

Both prompts produce a VIP label, but on different grounds: membership in one company's executive team in the first, and belonging to a top account in the second.

The connector's tool list has names for this kind of guest work. For adding, seating and checking in people, it includes `add_guests_from_contacts`, `add_party_member`, `assign_guest_to_seat`, `assign_guests_to_table` and `check_in_guest`. Its bulk tools include `bulk_tag_guests` and `bulk_untag_guests`, `bulk_group_guests` and `bulk_ungroup_guests`, along with `bulk_update_import_contacts` and `bulk_update_plus_one_allowance`. The example prompts themselves are written in ordinary language and name none of these tools.